**Endpoint status**, **Failures per minute**, **Block rate**, **Circuit breaker tripped** and **Recent errors** make up the health area for Claude Enterprise Inference hooks. Status reads Healthy, Tripped, Not enforcing, or Not configured before you save an endpoint. The failure figure averages the last 2 minutes. Block rate gives denials as a share of your AI security server's verdicts and appears while the rollout percentage is below 100. All of it is best-effort: when Anthropic can't read the counters, the panel shows zero failures and no errors, so clean readings alone don't prove health.